## Design note: memory consistency across self-hosted Managed Agents sessions

When several Claude Managed Agents sessions share a memory store, the environment type affects how soon one session sees what another wrote.

**Where the data lives.** In a self-hosted environment, the files under `/mnt/memory/` are a working copy kept by `EnvironmentWorker` (Python, TypeScript or Go SDK). The authoritative store remains on Anthropic's side. Memory versions, redaction, and viewing or editing in the Console therefore behave as they do for cloud sessions.

**How the copy stays current.** Reconciliation happens after tool calls and is capped at once per sync interval, which defaults to 15 seconds. Each pass moves data both ways: remote changes come down to disk, and files changed by the agent go up. A normal session end adds a final sync and up to 30 seconds for flushing uploads before the directories are removed.

**What that means for sharing.** If session A records a note, running session B sees it only after A has synced and B has synced too. That usually takes well under a minute. Cloud sessions, where Anthropic mounts a live FUSE filesystem, observe each other's changes almost immediately. A design in which concurrent sessions hand information over through a store should tolerate the delay on self-hosted infrastructure.

**What observers see.** The worker places store directories in the file tools' `allowed_roots`, and `access: "read_only"` stores in `read_only_roots`. Since the agent uses plain `read`, `write`, `edit`, `glob` and `grep` on them, memory activity shows up in the event stream as ordinary tool events.